A piano-practice coaching app can create and update per-user records on Claude Platform on AWS, yet its request for an enrollment link is denied. The developer expected the create or update permission to include it.

Enrollment URLs have a dedicated IAM action. The user profile routes map as follows:

```text
CreateUserProfile               POST   /v1/user_profiles
ListUserProfiles                GET    /v1/user_profiles
GetUserProfile                  GET    /v1/user_profiles/{id}
UpdateUserProfile               POST   /v1/user_profiles/{id}
DeleteUserProfile               DELETE /v1/user_profiles/{id}
CreateUserProfileEnrollmentUrl  POST   /v1/user_profiles/{id}/enrollment_url
```

Her policy names `CreateUserProfile` and `UpdateUserProfile` only, so the last route is uncovered. Adding `aws-external-anthropic:CreateUserProfileEnrollmentUrl` fixes it. All six actions are account-scoped: the statement needs `Resource: "*"`, because a workspace ARN as the resource does not grant them.